An escape room's booking chat wraps `process_user_input` in `try`/`except` to show a "please retry" banner, yet failed API requests never trigger it. Their error text lands in the chat bubble like a normal reply.

The method comes from Anthropic's example support chatbot (Anthropic Python SDK, `claude-opus-5-6`), which treats two failures differently. An exception from `messages.create` is caught and converted to `{"error": str(e)}`, and `process_user_input` then returns a string. A response with no usable text block raises an exception instead.

```python
# after a failed API call: a string is returned
if "error" in response_message:
    return f"An error occurred: {response_message['error']}"

# when no text block is found: an exception is raised
raise Exception("An error occurred: Unexpected response type")
```

The follow-up call after a tool result gets the same two treatments. The banner logic has to cover the returned string as well as the raised exception.